`system` is the single string on a Claude Managed Agents (beta) agent that holds its system prompt. The field is `System` in C# and Go and `system_` in Ruby. For code migrating from the Claude Agent SDK, it replaces two things at once: the `system_prompt` option (TypeScript: `systemPrompt`) and the `CLAUDE.md` hierarchy. In Python:

```python
agent = client.beta.agents.create(
    name="weather-agent",
    model="claude-opus-5-6",
    system="You are a concise weather assistant.",
)
```